An administrator who prefers the browser can switch on the required services from the Claude page or from **APIs & Services** in the Google Cloud console. The command-line equivalent for Claude Models on Google Cloud (Anthropic managed) names both services in one call:

```bash
gcloud services enable claude.googleapis.com \
  anthropic-managed-claude.cloudpartnerservices.goog \
  --project=my-project-id
```

Whichever route you take, a given project needs it only once. To confirm the result, run `gcloud services list --enabled --project=my-project-id` with your own project ID and look for the two names.